After photographing a cottage over two days, a rental host finds that the morning shots look cold and the evening shots look golden. She wants the whole set to share one mood without adjusting each picture on its own.

Batch editing, which means editing many photos together, is a use named for Adobe for Creativity, a plugin in the Claude marketplace. Its listing suggests this prompt: "Batch edit these photos — make them warm, consistent, and cinematic."

The prompt addresses her problem because it asks for consistency across the set and describes the desired look in ordinary adjectives. It also matches the listing's broader description, which says that the plugin brings together Adobe Creative Cloud tools for images, vectors, design, and video and can edit multiple assets at once.